**Q: What target has Juno's CEO set for cutting the time to diagnosis?**

Marshall Gould, co-founder and CEO of Juno, said the company wants "to take the average time to diagnosis from 7.6 years down to just a couple of months, if not days." The quote comes from Anthropic's case study on Juno, an AI health assistant for people with chronic illness whose voice and text agents run on Claude. The 7.6-year starting point is the average that studies have found for reaching a correct diagnosis of a rare condition in the U.S. Gould's statement is an ambition for the company and does not report an outcome already achieved.